**Six tools for crypto spot markets in Claude**

Spot-market data on digital assets is handled by six tools in one Claude marketplace connector. They are `fetch_spot_instruments`, `fetch_spot_tick`, `fetch_spot_ohlcv`, `fetch_spot_orderbook`, `fetch_spot_trades` and `fetch_spot_toplist`. The last of these is the only tool in the connector's list with "toplist" in its name. All six belong to the CoinDesk Data & Indices Connector, which appears in the marketplace as "CoinDesk" and lists spot prices among its data.